An engineer at a furniture retailer is retiring an old Slack channel for returns. Her runbook turns Claude off in one apply and removes the channel in the next. In her organization the first step is refused, and so is an attempt to set up a replacement channel.

The cause is a restricted compliance configuration, such as zero data retention, which limits what a Terraform apply can do with Claude Tag (beta, Claude Enterprise organizations only). Under one, the Claude Tag API refuses requests that set up a channel, attach a Bundle, or change a setting. Switching `enabled` is a setting change.

Removal still works, and the API removes the channel even while Claude is on there. She should skip the runbook's first step and leave `enabled` unchanged before removing the `anthropic_beta_claude_tag_slack_channel` resource. The removal includes the channel's sessions and memory and can't be undone.